Moving a Claude application onto Google Cloud's Anthropic-managed route involves checking credentials, client settings and feature support. The last item matters because Claude Models on Google Cloud (Anthropic managed) does not support every feature, and Anthropic documents the ones left out. Credentials and settings are specific to this offering's SDK client, which exists per language under the name `AnthropicGoogleCloud`.